**Q: Error handling in the Claude Cookbook's Slack data analyst bot: where do exceptions end up?**

They are posted to the Slack thread. Both `start_analysis`, which starts a Claude Managed Agents session, and `continue_session`, which runs follow-up turns, wrap their work in `try/except`. The follow-up function, using beta calls from the Anthropic Python SDK, shows the pattern:

```python
def continue_session(session_id: str, channel: str, thread_ts: str, text: str) -> None:
    try:
        client.beta.sessions.events.send(
            session_id,
            events=[{"type": "user.message", "content": [{"type": "text", "text": text}]}],
        )
        relay_stream(session_id, channel, thread_ts)
    except Exception as e:
        app.client.chat_postMessage(
            channel=channel, thread_ts=thread_ts, text=f"Analysis failed: {type(e).__name__}: {e}"
        )
```

The user sees "Analysis failed:" followed by the exception's class name and message. `relay_stream` is the bot's function that reads session events and posts results, and `app` is the Bolt for Python app.